**Q: What's the full procedure to get a real version number instead of `unknown` for a Claude Code plugin installed from a git repository?**

Run four commands in your shell, replacing `formatter@my-marketplace` with the plugin's `name@marketplace` line from `claude plugin list`:

```shell
claude update
claude plugin marketplace update my-marketplace
claude plugin update formatter@my-marketplace
claude plugin list
```

The first brings Claude Code to v2.1.302 or later, which clones in a format it can read the commit from. The second refreshes Claude Code's copy of the marketplace (the plugin catalog), which holds the commit for plugins inside the marketplace repository. The third rewrites the plugin's recorded version. In the last command's output, the `Version:` line should show a value such as a 12-character commit ID. An update changes one scope's block per run, so other scopes may need a rerun with `--scope`.